A comic-publisher workflow tool is adding an agent that runs in isolation for each publisher and should be able to charge only that publisher's Claude account. The provisioning script stops at one publisher, because there is no credential to hand over.

What the script wants is the per-customer OAuth access token from Linked billing, part of Claude Platform OAuth, a Beta Service whose behavior can change. Such a token can bill only its own customer, which suits code that the developer doesn't fully control. A customer who approved only the deprecated scope has no access token of their own, so this setup isn't available for that publisher as linked. Refreshing per-customer tokens requires **Offline access** to be on for the app and the customer's approval of `billing:attribution offline_access`.